**I'd rather not install anything. I believe Claude Cowork works without the desktop app, but would I be missing something?**

You're right that the desktop app isn't required, because Claude Cowork also runs on web and mobile. What you'd miss is access to your own machine. The desktop app adds the folders and applications on your computer, which web and mobile can't reach. Anthropic's advice is to start with the desktop app if that's where your work lives. A task that depends on a folder saved on your laptop, for instance, calls for the desktop app.